Of three connection faults that can break a Claude Managed Agents job, only one is reported up front. A mistyped credential stays quiet until its first use. So does a blocked host that the agent contacts solely from the sandbox while running, for example through a shell command. The fault that is caught early is an MCP server host blocked by the environment's `limited` networking, and the call that rejects it, with a 400, is `sessions.create()`.